**Q: Our marketing team wants answers out of our Subtotal purchase data, but none of us can write database queries. I assume we'd need an analyst writing SQL to use the Claude plugin?**

No, SQL isn't needed. The plugin Subtotal: For Brands brings Subtotal's purchase data into Claude so that people can ask questions in plain English instead of writing SQL or exporting reports. Marketing teams are one of the three audiences that it names, alongside insights teams and operations teams. The data in question is the verified purchase history that consumers choose to share from their retailer accounts. Someone on your team could ask Claude about top products or monthly trends in an ordinary sentence.